Claude Fable 5.2 has these list prices in USD per million tokens:

| Token type | Price |
| --- | --- |
| Input | $8 |
| 5-minute cache write | $10 |
| 1-hour cache write | $16 |
| Cache read | $0.20 |
| Output | $40 |

The three cache rows apply to prompt caching, where a prefix is written once and read by later requests. The read price is specific to this model.